**Comparing the Three Tool Families of Trussi AI**

Trussi AI is a Claude marketplace plugin that connects Claude to the Trussi roofing CRM. Its listing names 24 tools. Every name starts with the prefix `trussi_`, followed by one of three verbs: create, get or list.

**Create: three tools.** This is the smallest family. Its names cover a calendar event, a comment and a quote.

```
trussi_create_calendar_event
trussi_create_comment
trussi_create_quote
```

**Get: ten tools.** These names refer to activity, collections, the dashboard, the leaderboard, marketing channels, the pipeline, profit analysis, a project, a project's worksheets and the revenue trend.

```
trussi_get_activity
trussi_get_collections
trussi_get_dashboard
trussi_get_leaderboard
trussi_get_marketing_channels
trussi_get_pipeline
trussi_get_profit_analysis
trussi_get_project
trussi_get_project_worksheets
trussi_get_revenue_trend
```

**List: eleven tools.** The largest family is named for calendar events, company documents, customers, dead lead reasons, the job catalog, locations and production orders, along with four project-level items.

```
trussi_list_calendar_events
trussi_list_company_documents
trussi_list_customers
trussi_list_dead_lead_reasons
trussi_list_job_catalog
trussi_list_locations
trussi_list_production_orders
trussi_list_project_activity
trussi_list_project_comments
trussi_list_project_files
trussi_list_project_supplements
```

Some subjects appear in more than one family. Calendar events show up in both `trussi_create_calendar_event` and `trussi_list_calendar_events`. Comments appear in `trussi_create_comment` and `trussi_list_project_comments`. Activity appears in `trussi_get_activity` and `trussi_list_project_activity`. Project names are split as well: `trussi_get_project` and `trussi_get_project_worksheets` use the get verb, while project activity, comments, files and supplements use list. By count, get and list together make up 21 of the 24 tools, and create accounts for the remaining three.